A list of generic best practices will not serve a teacher as a set of personal AI values. To work, the values have to mirror the way that teacher really does the job and come from the teacher's own context. That is the premise behind the exercise "Build your personal AI value document" in the AI Fluency for K-12 Educators course on Claude Academy.